**Q: How do I get Claude to use Claude Science on my data? And can I hand it an entire folder?**

With the **Claude Science: Research and analysis** plugin set added, start a new chat and attach your data. Then either select **Science** in the message box's **+** menu or name Claude Science in your message, and ask about the file:

```text
Use Claude Science to test whether the treated and control groups in this
file differ. Tell me which test you'd use and why before you run it, then
make a figure.
```

A whole folder goes in through the Claude desktop app. Open the app, select **+** in the message box, and then select **Add folder**.